An office manager arranges travel for a small architecture firm. A colleague suggests that she use Claude to find hotel rooms, and before adding anything she wants to know which functions the add-on actually brings.

The answer is in the "Tools" part of the Booking.com plugin's listing in the Claude marketplace on claude.com. It shows a single entry:

```
accommodations_search
```

That one tool fits the listing's description, which says the plugin lets users search, compare and find stays such as hotels and homes directly in Claude, and filter by criteria like price, ratings and facilities.

She should not treat the list as permanent. The same page states that Anthropic does not control which tools developers make available and cannot verify that they will work as intended or that they won't change.